**Q: I've been assuming the Energy Aspects connector for Claude is just a pile of long research reports. Is that all there is to it?**

No, research reports are only one of three content types that the Energy Aspects connector draws on. The first is in-depth research publications, which contain analysis and forecasts. The second is EA Live posts, which carry intraday market commentary written by analysts, meaning commentary issued during the day. The third is a library of quantitative timeseries, that is, numerical data recorded over time. Together these give an AI agent long-form analysis, real-time analyst views, and numbers on oil, gas, power, and related energy markets.